**Maintaining a Keycloak realm for self-hosted Claude Managed Agents long term: what follow-up do role edits need, and what about changed claim values in the grants?**

After a change to roles, repeat the role removal test: for each role, remove only it from the test agent's user, call a tool that needs it, and expect `did not accept` in the session's deployment log.

A new `sub` or `platform` makes grants fail until you update Keycloak. For `sub`, update the users' identity provider links, where it's the **User ID**. For `platform`, update the client profile whose `jwt-claim-enforcer` executor limits that claim. Have the deployment's operator tell you about such a change before an upgrade.